A paralegal joining a small firm is asked to check that each client file holds the same basic information, and he wants to know what a complete one looks like. In the privacy-legal plugin of Anthropic's claude-for-legal repository, the matter-workspace skill writes a `matter.md` file from a fixed template.

The file opens with a work-product header, which comes from the `## Outputs` section of the plugin config and differs by role. Next come the matter title and four fields:

```markdown
# Matter: [Client] — [short description]

**Slug:** [slug]
**Opened:** [YYYY-MM-DD]
**Status:** active
**Confidentiality:** [standard / heightened / clean-team]
```

Six sections follow: Parties (client and counterparty), Matter type, Key facts, Matter-specific overrides, Related matters and Notes on confidentiality. The paralegal can check each file against that list.